A developer learning to build agents wants to see how an example agent is told about the business it works for, and she wonders whether the company figures she finds are real. The file to read is `claude_agent_sdk/chief_of_staff_agent/CLAUDE.md` in Anthropic's claude-cookbooks GitHub repository. Titled "CLAUDE.md - Chief of Staff Context", it is the project context file for the example Chief of Staff agent among the Claude Agent SDK recipes.

The file describes a sample company called TechStart Inc. Its figures, people and decisions are sample data, so she should not quote them as facts about an actual business. To get the file, she clones the repository and moves into the recipes folder:

```bash
git clone https://github.com/anthropics/claude-cookbooks.git
cd claude-cookbooks/claude_agent_sdk
```

From there, the path is `chief_of_staff_agent/CLAUDE.md`.